# Worked example: an asylum declaration in `guide` mode

A student in a law school clinic needs a client declaration for an asylum matter and uses the draft skill of the legal-clinic plugin in Anthropic's claude-for-legal repository. The command takes the document type as its argument:

```
/legal-clinic:draft asylum-declaration
```

The skill's common immigration templates include the client declaration, along with the I-589 asylum application narrative, motion to change venue, motion to continue, FOIA request and country conditions summary. (A housing student would find the eviction answer, demand letter for repairs or deposit, motion to stay execution and discovery requests.)

Claude is next told to read the intake summary or case notes and check each fact that the document needs, noting whether it came from intake, from a client document, or must still be obtained. Suppose the notes lack the client's entry date. The skill forbids guessing, so the gap is marked:

```
[FACT NEEDED: client's entry date — get from I-94 or ask client]
```

Assume the pedagogy posture, the setting that governs how much Claude writes, is the default `guide`. Claude is instructed to lay out the structure and checklist and ask the student to draft each section. Its feedback covers register, reading level, required elements and omissions. Only after the student has made one attempt does it offer to fill a section.

As in every posture, the output includes a line that begins "Pedagogy mode: [assist/guide/teach] — set by your supervisor's guide", here filled in with `guide`, followed by a description of what the student did and what the skill did.